**Metadata versus download: two ways to check a Claude-generated file**

For a file that the assistant created via tool use, the Claude Compliance API reports an MD5 hash in two places. The two differ in location, encoding and what they describe.

**The `md5` field**

- It is part of the `GeneratedFileRetrieveResponse` object, returned by `GET /v1/compliance/apps/chats/generated-files/{claude_gen_file_id}`.
- It is written in lowercase hex.
- It is the hash of the stored file.
- It is null when no stored hash is available.

**The `Content-MD5` header**

- It is set by the sibling endpoint "Download a Claude-generated file", `GET /v1/compliance/apps/chats/generated-files/{claude_gen_file_id}/content`, which downloads the file's binary content.
- It is encoded in base64, per RFC 1864.
- It is computed over the exact bytes that the endpoint serves.

One value is hex and the other is base64, so code that reads both has to handle two encodings.

The metadata object describes the stored file in other ways as well, each subject to availability. `size_bytes` is a number giving the stored file's size in bytes, and `mime_type` gives the stored file's MIME type. `created_at` is the file's creation timestamp in date-time format. All three are supplied when available and can otherwise be null, just as `md5` can. A client that reads the metadata before downloading should therefore be ready to find the size, type, timestamp or stored hash missing.